**A blank chat window while Claude Sonnet 5.5 keeps calling tools**

The screen stays quiet for a long stretch even though Claude Sonnet 5.5 is writing about what it found and what comes next. A client that displays only `text` blocks catches just the short remarks. Anything longer than a sentence or two travels in another block type, and under the default `thinking.display` that block's text is empty. In real-time products such as chat, get summaries of the notes and show every `thinking` block containing text. Those blocks are called progress-update `thinking` blocks.